**Where an MCP request states its version and capabilities**

Under version 2026-07-28 of the Model Context Protocol (MCP), a server can read the protocol version and the client's capabilities from each individual request, because all requests include both. The field that holds them is `_meta`. In the other direction, each result is labeled with its type, with `"complete"` as one example value, and the field for that label is `resultType`:

```json
"result": {
  "resultType": "complete"
}
```

This excerpt omits the result's other fields.